**I'm new to on-call. What order of investigation does the On-Call Kit's sample incident INC-2001 walk through?**

INC-2001 is a fictional test fixture in Anthropic's `oncall-kit` repository, and its responder, Priya Shah, works through these steps:

1. She tests a first guess, runner capacity, and rules it out because `runner.available` is flat.
2. She scopes the problem by comparing failure rate per pipeline over 6 hours with the previous day, using `sum(ci.test.failures) by (pipeline)`.
3. She checks the timeline: the releases feed and merges to `ci/` paths in the last 2 hours.
4. She pulls one full failure log from the log store and reads it instead of relying on the summary.
5. She names the root cause, an over-matching skip-filter config, and the filter change is reverted.
6. At +34m, with metrics back to baseline, she resolves the incident.